`invalid_request_error` with HTTP status 400 is how the Claude API reports a problem with the thinking types `"disabled"` and `"between_tools"`, for example a model that does not accept the type or an effort level that is too high. Some of these messages say "thinking is disabled." Read that phrase broadly, since it covers requests that use `"between_tools"` on Claude Sonnet 5.5 as well as requests that use `"disabled"`.